Dashboards, settings screens and pre-meeting setup in a Zoom App belong in the main Zoom window, outside any meeting. An app loaded there has no participants, sharing or meeting context to work with, and a call to `getMeetingContext()` will fail. It can still read the user's `screenName` and can use `connect()` to sync later with an instance of the app inside a meeting. The Zoom Apps SDK reference in the partner-built Zoom plugin (Anthropic's knowledge-work-plugins repository) names this running context `inMainClient`.

```javascript
const user = await zoomSdk.getUserContext(); // works in inMainClient
await zoomSdk.connect();
```